A contractor building a construction-estimating product wants contractors' firms to approve it with their Claude accounts. He can't tell where the product gets its identifier, or how customers will recognize it when asked for approval.

Both come from an OAuth app, the product's registration with Anthropic in Claude Platform OAuth, which is in beta. An Admin of the developer's own Claude organization creates the app in the Claude Console, and the app gives the product a client ID. If he isn't an Admin there, he needs one to create it. On Claude's approval page, customers see three things about the app: its name, its logo, and what it asks for. Choosing the name and logo that firms already associate with the estimating product helps them recognize it.